**Service account for the EFS key, global region?**

*Cloud KMS key is ready. We only use Claude's global endpoint on Google Cloud.*

The EFS key service, which needs access to your Enterprise Frontier Safeguards (beta) key, has one address per region. The US address is `cmek-service@pinnacle-antfort-ar-us.iam.gserviceaccount.com`; put `ar-eu` or `ar-global` in place of `ar-us` for the others. Yours needs two roles:

```bash
gcloud kms keys add-iam-policy-binding KEY \
  --project=KEY_PROJECT_ID --keyring=KEY_RING --location=LOCATION \
  --member=serviceAccount:cmek-service@pinnacle-antfort-ar-global.iam.gserviceaccount.com \
  --role=roles/cloudkms.cryptoKeyEncrypterDecrypter

gcloud kms keys add-iam-policy-binding KEY \
  --project=KEY_PROJECT_ID --keyring=KEY_RING --location=LOCATION \
  --member=serviceAccount:cmek-service@pinnacle-antfort-ar-global.iam.gserviceaccount.com \
  --role=roles/cloudkms.viewer
```

If the same key also serves `us` or `eu`, run both commands again with that region's address.